**I'm backfilling a "which policy applied" column across our stored events, and the earliest rows have nothing to fill it from. Any rule for inferring it?**

There is one. Claude Managed Agents (beta) names the permission policy in the `evaluation` object on tool-use events, and events recorded before that field was introduced leave it out. Infer the policy from the outcome in `evaluated_permission`:

| `evaluated_permission` on an older event | Read the policy as |
| --- | --- |
| `"allow"` | `always_allow` |
| `"ask"` | `always_ask` |

A missing `evaluation` has one other cause. If the outcome is `"deny"` because the agent named a tool not enabled in the session, no policy was evaluated, so there is none to record.